**The budget change that vanished with a config push**

A language-tutoring startup's deploy script pushes new agent settings and a higher spending limit to a live session in one request. The request fails, and the limit stays where it was.

The session had an open workflow run, an execution of a multi-agent program that was generating exercises. In Claude Managed Agents (beta), updating the session's `agent` returns 400 with `error.details.error_code: "workflow_run_open"` while any run is open, paused ones included. A request that carries other fields too, such as `budget`, is rejected whole.

The script has two ways to clear the path: wait until every run has its `workflow_run.status_ended`, or send a `user.message` asking the agent to stop its runs. Editing the underlying agent instead is accepted, but this session keeps its own copy of the agent.